**Q: Some clients hold alternatives on a separate platform. When does the pre-meeting skill in Claude for Financial Advisors go and look there?**

It does so through a lightweight held-away alts check. Each connected alternative-investments platform (for example CAIS, iCapital or Addepar) whose holdings the prep doc doesn't already read gets one extra `source-extract` subagent read. A platform already read is skipped, since its holdings report its alts through lookthrough.

Claude must search for each platform by its own name before deciding none is connected; a search for the CRM, portfolio system or custodian doesn't cover them. Where the need for the read depends on which system the advisor names as book of record, it waits for that answer and goes out only if the platform's holdings remain unread.